An analyst at a policy institute is preparing a briefing on how AI companies say they will cooperate with others on cyber defense. He needs Anthropic's position in its own words, including whom it names as collaborators.

He finds it in "Bringing the cybersecurity capabilities of Claude Mythos 5 to more defenders," which Anthropic published on August 21, 2026. In its closing part, Anthropic wrote: "We will continue to work with government partners, organizations, open-source maintainers, and the broader industry to build the resilient cyber infrastructure today’s highly capable AI models demand."

The sentence names four groups and one goal, resilient cyber infrastructure. The view that today's highly capable AI models demand such infrastructure is Anthropic's, so the analyst records it that way in the briefing and describes the cooperation as a stated intention to keep working with those groups.